A hospital billing vendor runs two projects, a claims follow-up agent that handles patient records and a code-migration agent that doesn't. The first belongs to an organization with HIPAA readiness, the second to one with legacy zero data retention (Legacy ZDR). An architect proposes building both on Claude Managed Agents.

The answer differs by project. No Claude Managed Agents feature is eligible for HIPAA readiness, so protected health information (PHI) from the claims agent must not go through it. For that workload, the architect can look at Messages API features marked "Yes" for HIPAA and confirm them against the signed Business Associate Agreement and the HIPAA Implementation Guide.

For the migration agent, exactly one Managed Agents case is eligible for Legacy ZDR: self-hosted Managed Agents. That exception covers Legacy ZDR only and doesn't make self-hosted Managed Agents eligible for HIPAA readiness.